At a small architecture practice, the IT administrator wants a Bundle attached to the office's Slack workspace rather than to one particular channel. The Anthropic Terraform provider covers this case in `anthropic_beta_claude_tag_bundle_target`, the resource that attaches one Bundle to one target. Its optional string argument `slack_workspace_id` holds the identifier of the workspace, a value that starts with `slws_`. He sets it alongside the two required arguments: `bundle_id`, which starts with `capp_`, and `type`, for which "slack_workspace" is the value naming this kind of target.

Should the practice move to a different workspace, editing `slack_workspace_id` will not adjust the existing attachment. The argument cannot be updated in place, so a change destroys the resource and creates it again.